A data analyst opens an empty Python notebook to prototype an assistant in which Claude answers calculation questions with help from Wolfram Alpha. Before writing any logic, she needs to know what belongs in the first cell. The Claude Cookbook recipe "Using the Wolfram Alpha LLM API as a tool with Claude" (April 3, 2024) begins with this setup, using the Anthropic Python SDK:

```python
import json
import urllib.parse
import requests
from anthropic import Anthropic

client = Anthropic()

WOLFRAM_APP_ID = "YOUR_APP_ID"
MODEL_NAME = "claude-haiku-5-5"
```

Each import has a later job in the recipe. `json` prints the tool input and result, `urllib.parse` encodes the query for a URL, and `requests` makes the HTTP call to Wolfram Alpha. `client = Anthropic()` creates the Claude API client, and `MODEL_NAME` selects `claude-haiku-5-5` for both model requests. She replaces `YOUR_APP_ID` with her own Wolfram Alpha AppID.